Near the end of a long session, a grant-writing assistant returns a draft that stops mid-paragraph. The developer had assumed that an oversized request would be rejected up front, and no error ever appeared.

The Claude API accepts a request even when its input plus `max_tokens` is larger than the context window. If generation then reaches the limit, it ends with a `stop_reason` of `model_context_window_exceeded`. The assistant should check for that value to recognize a draft that ran out of room.

Reasoning contributes to the squeeze. Thinking in the current request uses the window, and so does thinking from earlier turns on a model that keeps it, such as Claude Opus 4.8. To see the limit coming, the app can use token counting, which measures a conversation before it is sent.